**The plugin is still there after a failed removal**

Chidi, who looks after developer tooling at a logistics firm, tried to remove a Claude Code plugin. The failure line went on to say `"formatter" was not uninstalled:` and named a settings file. He worries that the plugin is half removed and its saved configuration lost.

Nothing was lost. `claude plugin uninstall` checks that the settings for the targeted scope no longer switch the plugin on. When Claude Code can't confirm that, the plugin stays installed with everything it saved, and the message names the settings file concerned. This settings check requires Claude Code v2.1.282 or later.

A script can recognize the case with `--json`:

```bash
claude plugin uninstall formatter@my-marketplace --scope project --json
```

The object on the last line of stdout then carries `failureCode: "settings_still_on"`.